**What's the exact entry for the wait tool in the `tools` array? And we have a little polling helper whose name happens to be `wait`, in case that matters.**

For async tools on the Claude API, the wait tool lets Claude wait for a slow tool's result. Its type is `wait_20261101` and its name is `wait`:

```json
{ "type": "wait_20261101", "name": "wait", "max_wait_seconds": 600 }
```

Your helper does matter. A custom tool named `wait` doesn't count as the wait tool, so it can't stand in for this entry, and `tools` can't hold both at once. Give your polling helper a different name before you add the entry above.